A cron-scheduled deployment in Claude Managed Agents (beta) may stop creating sessions and turn up archived with no run record to explain it. That pattern follows when its own agent is removed. The timing depends on how: the deployment is archived at once if the agent was archived, or at the next scheduled trigger, which notices the agent is missing, if the agent was deleted. Either route ends in the terminal archived state.